To avoid running out before a deadline, a grant reviewer kept a tally on a sticky note of how often she had used Claude that week. The **Usage** tab in the Claude for Government Account portal replaces that guesswork. It shows how much of her personal allowance she has used and when the allowance next resets. The reset time matters, because if a limit fills, her access pauses until it resets. To check, she opens her agency's Claude for Government address followed by `/gateway` in a browser, signs in, and selects **Usage**. Questions about the allowance itself go to her organization's owner.